# How to Abstract a Facility Procedure with the procedure-coding Skill

The procedure-coding skill, published in Anthropic's `anthropics/healthcare` GitHub repository, gives Claude instructions for pulling billable items out of clinical documentation. These steps collect its rules for an operative or interventional encounter in a hospital outpatient setting.

**1. Identify the procedure from the procedure note.** Anything involving an incision, injection, scope, repair or manipulation counts as a procedure or surgery. The skill says to abstract it from the procedure note and not from the plan.

**2. Read for devices in two places.** For any catheterization, endoscopy, interventional or implant procedure, check both the operative narrative and the supply or implant log. Operators often mention a device only in passing, with phrases like "wire advanced," "sheath placed," or "device deployed." Look for guide wires, introducers or sheaths, diagnostic or guiding catheters, leads, stents, closure or embolization devices and balloons. Under hospital outpatient rules, every single-use device the procedure consumed codes separately as a C-code, which belongs to HCPCS Level II, the set of codes made of one letter and four digits.

**3. Check the drugs given during the stay.** Certain injectable drugs administered in a hospital outpatient encounter have a pass-through C-code of their own. Scan the medication-administration record or the nursing notes for IV-push or infusion drugs and match each by drug name.

**4. Remove what does not belong.** Strike any service that was planned but never performed, any result referenced from an earlier date, and any item already bundled into the procedure's global package.